An operations manager who files research documents wants to know what a finished company profile will be called, where it will land and how it gets built.

Step 4 of the S&P Global tear-sheet skill, in Anthropic's anthropics/financial-services repository, covers all three. Claude first reads `/mnt/skills/public/docx/SKILL.md` for the mechanics of creating a Word file, which use docx-js via Node. It applies the skill's Style Configuration and the formatting in the audience's reference file. The output name follows a fixed pattern, shown here with the skill's example:

```
[CompanyName]_TearSheet_[Audience]_[YYYYMMDD].docx
Nvidia_TearSheet_CorpDev_20260220.docx
```

The name therefore carries the company, the audience type and the date. Claude saves the file to `/mnt/user-data/outputs/` and presents it to the user.